Partway through a subtitling job, a project manager at a translation agency opens the job's progress panel and sees new activity, but none of the steps that came before. The panel is working as designed. Claude Managed Agents (beta) lets an application follow a session in real time by streaming its events, and a stream carries only what the session emits after that stream opens. Earlier events are not delivered on it. In the Python SDK, the stream is a context manager:

```python
with client.beta.sessions.events.stream(session.id) as stream:
    for event in stream:
        print(event.type)
```

To show a job from its beginning, the agency's developer opens the stream before sending the job's first message. For a panel opened late, the earlier steps come from the event history, which `client.beta.sessions.events.list(session.id)` returns.